A digital agency sets up a separate area in its Anthropic organization for each new client project. Amara, the operations lead, has been doing this by hand and wants it to happen automatically when a project is signed.

These areas are workspaces, and the Anthropic Python SDK manages them through `client.organization.workspaces`. A new one comes from `create(**params)`, which sends POST /v1/organizations/workspaces. `retrieve(workspace_id)` reads one with GET /v1/organizations/workspaces/{workspace_id}, and `update(workspace_id, **params)` changes it with a POST to that same path. All three return a `Workspace`. To see what already exists before creating another, Amara can call `list(**params)`, which sends GET /v1/organizations/workspaces and returns `SyncPage[Workspace]`.

```python
# client is the SDK client; the params dicts hold each request's parameters
existing = client.organization.workspaces.list()
created = client.organization.workspaces.create(**create_params)
current = client.organization.workspaces.retrieve(workspace_id)
changed = client.organization.workspaces.update(workspace_id, **update_params)
```